To send Anthropic, PBC material that someone else created for the Anthropic SDK for Rust project, a contributor does three things. They submit it apart from their own original Contributions. They give complete details of where it came from and of every license or other restriction they personally know about, such as related patents, trademarks and license agreements. They conspicuously mark it with the words "Submitted on behalf of a third-party: [named here]". The procedure comes from section 7 (Third-Party Work) of the project's Individual Contributor License Agreement v2.2.